A number theorist has a conjecture that seems too big for one pass of reasoning, and she wants it attacked from several angles at once over an afternoon. The `/math-proof:siege` skill, one of two in Anthropic's math-proof plugin for Claude Code, is the multi-agent option. Her own session does no mathematics. Instead, for hours, it runs rounds of sub-agents, separate agent runs that each start fresh. In every round, a sub-agent called the judge writes a few self-contained questions. Independent workers then answer those questions in parallel. The judge keeps a ledger that records what has been proved, what has been refuted and what is still open. She begins by entering `/math-proof:siege` followed by the complete problem statement or the path of a file that holds it.